Whether the words a member types to search chats on iOS travel in the request URL depends on the installed app version. Builds below 1.260916 put them there, where logs outside a Claude Enterprise organization's customer-managed encryption key (CMEK) might record them. From 1.260916 onward, chat search leaves them out of the URL, so the remedy is an update of Claude for iOS.